# Moving Files In and Out of a Claude Managed Agents Session (TypeScript)

A Claude Managed Agents session is one run of a stored agent inside an environment. Files cross the session boundary in two directions, and both directions use the beta Files API, which the TypeScript SDK (`@anthropic-ai/sdk`) exposes as `client.beta.files`.

Input takes two steps. The file is uploaded first, and the upload returns an object with an `id`. That ID then goes into the `resources` array when the session is created, together with a `mount_path` that says where the file is mounted.

```typescript
import fs from "fs";

const file = await client.beta.files.upload({
  file: fs.createReadStream("data.csv"),
});

const session = await client.beta.sessions.create({
  agent: { type: "agent", id: agent.id, version: agent.version },
  environment_id: environment.id,
  async_tools: { type: "enabled" },
  resources: [{ type: "file", file_id: file.id, mount_path: "/data.csv" }],
});
```

Here `agent` and `environment` are objects created earlier, and `client` is an `Anthropic` instance.

Output depends on a directory. Whatever the agent writes to `/mnt/session/outputs/` during the session can be listed and downloaded afterwards through the Files API. The listing is scoped to one session by passing the session ID as `scope_id`, along with the Managed Agents beta value:

```typescript
const files = await client.beta.files.list({
  scope_id: session.id,
  betas: ["managed-agents-2026-04-01"],
});
```

The entries are in `files.data`. They are not limited to the agent's output, because files that were mounted as inputs, such as `data.csv` above, are in the same list. Each entry carries a `downloadable` field, and a download loop passes over the entries where it is falsy by starting with `if (!f.downloadable) continue;`.